A crop-advice service for orchard growers keeps an inventory spreadsheet of its dependencies, with one column for the dated version of each outside API it talks to. The cell for Claude is blank, and the Gradle file shows only this:

```kotlin
implementation("com.anthropic:anthropic-java:3.27.0")
```

The value to enter is `2026-10-21`. In the Anthropic Java SDK, requests go out under the Claude API version that was current when the SDK's major version shipped, and release 3.0.0 was the first to use `2026-10-21`. Because 3.27.0 shares major version 3, it sends requests under that same API version.

The same rule answers the reverse question for the team's older irrigation scheduler. If its SDK release is earlier than 3.0.0, it is not on `2026-10-21`, and getting there requires upgrading to the 3.x major line.